A whole message request can be assembled as one object first and sent afterward when using the Anthropic Ruby SDK. The object is splatted into the method with `**`, so its fields become the arguments of the call, as in `anthropic.messages.create(**params)`. For creating a message, the Params class to instantiate is `Anthropic::MessageCreateParams`.

```ruby
params = Anthropic::MessageCreateParams.new(
  max_tokens: 1024,
  messages: [Anthropic::MessageParam.new(role: "user", content: "Hello, Claude")],
  model: Anthropic::Model::CLAUDE_OPUS_5_6
)

anthropic = Anthropic::Client.new
anthropic.messages.create(**params)
```